**Which profile is the "active" one, and when does it get used?**

*I thought my saved Anthropic profile outranked federation settings. That's how I remember it working.*

The active profile is whichever one the `active_config` file names, or `default` otherwise. In Python SDK v2 and TypeScript SDK v1, which use Claude API version `2026-10-21`, it is the last place a client looks when no credential is passed in code, behind the workload identity federation variables.

Your memory fits the older releases. TypeScript v0 put the active profile ahead of the federation variables. Python v1 did the same when `ANTHROPIC_CONFIG_DIR` was set or an `active_config` file existed. To keep using that profile in Python v2, set `ANTHROPIC_PROFILE` to its name, which is checked before the federation variables.